If a member's phone is stolen before anyone has created an Admin API key, a Claude Enterprise owner can still act from the browser. The claude.ai organization settings have a Members page with an action that terminates the sessions, trusted devices and OAuth tokens that the Admin API's beta sign-out endpoint would, and drops the same push-notification registrations. An owner's own account is the exception, and those sessions are ended from the owner's claude.ai account settings. The action's label is **Sign out everywhere**.